`log.yaml` is the investigation log that the internal-investigation skill, in the employment-legal plugin of Anthropic's claude-for-legal repository, has Claude create when a matter opens. Its first line is the work-product header, taken from the plugin config and differing by user role. The template then records the matter's details, an `issues` list derived from the allegation, and two lists that start empty.

```yaml
# [WORK-PRODUCT HEADER — per plugin config ## Outputs — differs by role; see `## Who's using this`]
matter: "[matter name]"
matter_slug: "[slug]"
opened: "[ISO date]"
attorney_directed: [true/false]
allegation: "[plain-language summary]"
complainant: "[name/role or anonymous]"
respondent: "[name/role]"
conduct_timeframe: "[approximate dates]"
investigation_type: "[HR/financial/executive/whistleblower/other]"
status: open
last_updated: "[ISO date]"

issues:
  - "[Issue 1 — derived from allegation, e.g. 'alleged hostile work environment']"
  - "[Issue 2 if applicable]"

entries: []

evidentiary_gaps: []
```